**Questions from new Claude Team and Enterprise users about sharing artifacts**

*What are the steps to share an artifact?*
Open it and click "Share." Add people from your organization and set each person's access level; Enterprise can add groups as well. Pick who else can open it under **Who has access**, copy the link, and send it.

*Can I share outside my organization?*
That is an owner's decision. On Team plans, email invitations outside the organization (beta) start on. External sharing starts off, unless the Team came from a Pro, Max, or Ultra account that was upgraded in place.

*What does an outside person with "Editor" access get?*
They can make changes and invite others. Deleting the artifact is not allowed, and their uploads are limited to images and videos. Anything in the artifact that relies on Claude or on your connectors doesn't work for them, although people invited to a doc can have their own Claude work on it.

*A colleague in another of our Enterprise organizations sees "Page not found." Why?*
Invitations between organizations under one parent organization are an Enterprise beta. The colleague has to sign in with the invited address, to an organization under that same parent. Someone with several organizations or a personal account switches to the right one first, or else sees "Page not found" or "This invitation isn't available." Artifacts must be on in their organization for them to comment, edit, or open a doc or sheet.

*How do I take access back?*
Look under **Invited from outside your organization** in the Share menu. You can change or remove anyone's access there and see when pending invitations expire. A removed person loses access immediately.